**Q: I use Claude Code for plenty of projects, and only one involves the Code Modernization plugin. What does it record when I run its commands, and does it report after every turn everywhere?**

When you type a Code Modernization command, its telemetry records which command it was, how far that system had got, and what it runs on: the operating system, python status and version, and whether the folder's path has a space or unusual characters.

The end-of-turn hook is narrower than you fear. It reports when a turn ends and the counts changed, and only in a folder where the plugin has left files such as `INTENT.md` or `PREFLIGHT.md`. There it sends how far the newest system has got and how the last business-rule extraction went: agents started, lost and unverified.